**Allowed values for Path and Cutting data basis in quote-build?**

On the internal cost sheet of the quote-build skill (Claude for Manufacturing plugin), Path names how an operation's hours were obtained and takes one of five values: routing, actuals, CAM path, feature path or first principles. Cutting data basis takes one of four: `plant_library`, `estimator_entered`, `fusion_default` or n/a. `plant_library` means the Plant context's cutting data table or a named Fusion tool library. `estimator_entered` means the estimator typed the data in during that run and it was recorded. An operation on `fusion_default` is demoted to rung 4 of the skill's four-rung hours ladder and labelled "library defaults, not plant data".